# Procedure: getting a host accepted on a Bundle credential

**Scope:** Claude Tag API (beta, Claude Enterprise organizations only), when a request to change a Bundle's credentials is refused because of a host. Start from `error.details.error_code`.

1. **`credential_host_not_allowed` (`400`).** A host in `allowed_hosts` or `auth.token_endpoint` is one that no credential can reach, for example one of Anthropic's own. Remove it.
2. **`credential_host_in_use` (`409`).** A read-only credential in the Bundle, identified by `error.details.credential_id`, already covers the host. Omit the host, or take it off that credential in claude.ai. An API update or delete of a read-only credential fails with `credential_read_only`.
3. **`credential_host_restricted` (`400`).** One of the organization's domain entries, called a "network rule" in the message, blocks the host or token endpoint, or holds its requests for approval. Remove the host if you can do without it. Otherwise continue.
4. **List your Bundles and read the domain entries of each.** Don't stop at the credential's own Bundle, because the entry can be in one that's attached elsewhere.
5. **Find a block entry that matches the host.** An entry limited to certain methods or paths still counts. Entries that require approval show up as block entries too.
6. **Judge the effect.** Proceed only if lifting the block is safe everywhere that the entry's Bundle applies.
7. **Edit the entry.** List just the hosts that must remain blocked, and replace any wildcard that covers yours. With no hosts left to block, delete the entry. If the API refuses, do this in claude.ai.
8. **If step 5 found nothing,** look in claude.ai, since Bundles that Claude Tag manages don't appear in the API's list. If the entry isn't there, contact your Anthropic account team.